The Corporate Counsel Plugin (`corporate-legal`) in Anthropic's claude-for-legal repository has a README table that matches roles to modules, the practice areas a user can activate. In-house M&A counsel use M&A. A corporate or assistant secretary uses Board & Secretary. A general counsel (GC) at a public company uses M&A, Public Company, and Board & Secretary, while a GC at a private company uses M&A, Board & Secretary, and Entity Management. Legal ops staff or a solo GC mix and match whichever modules apply.